Ravi develops an online whiteboard for tutors and wants an agent to test drawing. He needs the mouse button to go down at one spot, stay down, and come up only at a later step he controls separately.

The Claude Messages API browser toolset splits pressing from releasing. The `left_mouse_down` action presses and holds the left mouse button at a viewport coordinate. Its `target` is a `BrowserCoordinateTarget`, and an optional `tab_id` is available:

```json
{
  "target": { "type": "coordinate", "x": 200, "y": 200 }
}
```

It is paired with `left_mouse_up`, which releases the left mouse button at a viewport coordinate, and together they perform a custom drag. For a simple press, drag and release between two points, `left_click_drag` does all three in one action. Ravi's test needs the separate pair because it treats the press and the release as distinct steps.